A freelance developer has Zoom posting to her server whenever a client's meeting recording finishes, but she isn't sure where in the message the files are listed. The webhook handler in the Zoom plugin's Recording Download Pipeline (anthropics/knowledge-work-plugins) shows the shape:

```javascript
app.post('/webhook', async (req, res) => {
  const { event, payload } = req.body;

  if (event === 'recording.completed') {
    const { uuid, recording_files, host_email, topic } = payload.object;

    for (const file of recording_files) {
      await uploadToS3(file, uuid, topic);
    }
  }

  res.status(200).send();
});
```

The request body carries `event` and `payload`. The handler acts only when `event` equals `recording.completed`, and then reads four values from `payload.object`: `uuid`, `recording_files`, `host_email` and `topic`. It loops over `recording_files`, handing each file to `uploadToS3`, the example's download-and-upload function. Whatever the event, it answers with HTTP 200.